**Question:** Our old `sessionRetentionHold` sits in the gateway's `match: {}` policy. To replace it, do I only edit that policy, or build new ones?

**Answer:** Neither exactly. A hold in a Claude apps gateway's catch-all policy (`match: {}`) also covers the users of every other policy that omits the key. A hold in the Enterprise Admin Console's organization-wide settings likewise covers every per-group permission policy that omits it. Claude Desktop stopped reading the key on December 17, 2026, so set `chatSessionRetentionDays`, `taskSessionRetentionDays` (`coworkSessionRetentionDays` on the gateway and for devices before Claude Desktop 19.28495.0), and `codeSessionRetentionDays` to `3650` where the hold is, and also in every policy that sets any of the three. No new policy or reordering is needed. Remove the hold once the change reaches all covered devices.